# How to put a decision in an html-plan page

The html-plan plugin (in Anthropic's claude-plugins-community repository) produces a plan page that the reader answers in place. Decisions use the `doc-ask` block, which is a form.

**1. Write the question.** The first `<p>` inside the block is the question, and it may be at most 15 words long.

**2. Choose a control.** Radios let the reader pick one option. Checkboxes that share one `name` let them pick several. `<textarea name>` and `<input type=text name>` accept text, `<input type=range name min max value>` gives a scale, and `<ol class="rank" data-name="x"><li data-value="a">` gives drag to rank. Short options can sit side by side inside `<div class="opts-row">`.

**3. Name it uniquely.** No two controls on the page may share a control name.

**4. Mark your recommendation.** The option with `checked` is what the plan's author recommends. The page tags it "suggested", so a reader who says "I changed nothing" has given a full answer. The skill says never to leave a radio group without one.

**5. Show the consequence.** Adding `data-if="name=value"` to any element makes it appear only under that answer. The attribute also accepts `!=`, `~` for contains, and `&&`.

```html
<doc-ask id="retry">
  <p>Should a failed send retry on its own?</p>
  <label><input type="radio" name="retry" value="3" checked> Yes, 3 times, 5 minutes apart</label>
  <label><input type="radio" name="retry" value="no"> No <small>the user presses “Try again”</small></label>
</doc-ask>
<div data-if="retry=no"><doc-note tone="warn">Then claim 4 fires on the first failure.</doc-note></div>
```

Here three retries is the suggested answer. The warning note stays hidden until the reader selects "No", which sets `retry` to `no`.